**`/code-review` replaced `/simplify` in 2.1.147**

`/code-review` was the new name given to `/simplify` in Claude Code 2.1.147 (May 21, 2026). The renamed command reported correctness bugs at a chosen effort level, and passing `--comment` posted the findings as inline GitHub pull request comments. The old cleanup-and-fix behavior was removed in that release. An example with an effort level:

```
/code-review high
```